Wen is puzzled. She restricted the infrastructure repository so that Claude would only read it, yet Claude just commented on a pull request from the operations channel in Slack. The likely cause is overlapping grants in Claude Tag.

A **Read-only** level on a GitHub repository applies only where no other grant gives Claude write access to it. The repository stays writable in a channel in either of two cases: another grant that applies to the channel gives it at **Read and write**, or another grant covers it through **Every repository in**, the option that takes in a whole GitHub account.

For example, Wen's bundle may hold the repository as **Read-only** while a Slack-wide grant uses **Every repository in** for the same account. In that channel Claude can still write, so she needs to review every grant that reaches the channel.